Whether you must name a destination for Transcripts (readable prompt and response copies) and Safety Cases depends on your platform. Enterprise Frontier Safeguards (EFS, in beta) makes it mandatory for Claude Models on Google Cloud (Anthropic managed) and for Claude Platform on AWS, and leaves it up to you on Claude Platform. The value **Not copied to your storage** signals that Anthropic places no copies of them in your storage. The setting in question is **Safety Case and Transcript storage**.